`IMeetingService` is the starting point for reaching AI Companion helpers in the Zoom Meeting SDK for Windows. Calling `GetMeetingAICompanionController()` on it returns the `IMeetingAICompanionController`, and each helper's getter is then called on that controller. The example in the Zoom plugin, part of Anthropic's knowledge-work-plugins repository, checks both pointers and returns early if either one is null.

```cpp
IMeetingAICompanionController* aiCtrl = meetingService->GetMeetingAICompanionController();
if (!aiCtrl) return;

IMeetingAICompanionSmartSummaryHelper* summaryHelper = 
    aiCtrl->GetMeetingAICompanionSmartSummaryHelper();
if (!summaryHelper) return;
```